**Picking a model for a new service that relies on structured outputs. Our organization uses customer-managed keys. Does that narrow the choice?**

It does. In organizations that use customer-managed encryption keys (CMEK) on Claude Platform, structured outputs are turned off for Claude Fable and Claude Mythos models. The restriction also reaches tool definitions that set `strict: true`, since that option is part of structured outputs.

Choose a model outside those two families for this service. With other models the feature remains usable, and whatever data structured outputs store at rest is encrypted with your key. If the design depends on Claude Fable or Claude Mythos models, it has to work without structured outputs and without `strict: true` on its tools.